"Morning report" is the phrase a user of Anthropic's Claude for Manufacturing plugin can say to run the morning plant pulse (Chain 3) by hand. Saying it, for example at 6:15am, produces exactly the same page as the scheduled run. The plugin's README calls this a legitimate way to start and claims that it still gives a supervisor ninety minutes back.